**How do I see which Anthropic profile Claude Code is using, and how do I stop using it?**

Run `/status` in Claude Code. It confirms the active credential source and the name of the Anthropic credential profile.

To stop using the profile, unset the `ANTHROPIC_PROFILE` environment variable if you set it. Then authenticate another way, for example by running `/login` or by providing a key in `ANTHROPIC_API_KEY`. This is one way out when Claude Code reports `Anthropic profile login expired` and you'd rather switch credentials than renew the profile. A session that authenticates with an API key never sees that expired-profile message.